A robotics lab starts its log-analysis agents with more than one Compose file and gave the stack its own project name. A graduate student restoring the backup wonders whether plain `docker compose` commands will address the right stack.

For a Docker Compose restore of self-hosted Claude Managed Agents, two environment variables describe such a stack. When it uses extra Compose files, `COMPOSE_FILE` must list every file. That includes `docker-compose.yml` and any `docker-compose.override.yml`, not only the extras. For a stack with an egress file, the command is:

```bash
export COMPOSE_FILE=docker-compose.yml:docker-compose.egress.yml
```

When the stack has a custom project name, export that name as `COMPOSE_PROJECT_NAME`.

The lab has an override file too, so the student adds `docker-compose.override.yml` to the colon-separated list, then exports the project name. Both settings go in the terminal that runs every `docker compose` command in the restore.